**Guarding login-free routes in the road trip planner**

With no login in front of routes that spend the server's credentials, the road trip planner (a Claude Managed Agents quickstart in anthropics/claude-quickstarts) relies on a header gate. A request passes only if its `Origin` matches its `Host` and that `Host` is either loopback or listed in `ALLOWED_HOSTS`. Placing new routes under `/api/` keeps them covered, because all `/api/*` routes are gated by `src/proxy.ts`.